Whether a dream has ended determines which operation it accepts. In Claude Managed Agents, where dreams are research-preview memory curation jobs, a dream that is still queued (`pending`) or processing (`running`) can be canceled, but an attempt to archive it gets a 400. The picture flips for a dream that is `completed` or `failed`: archiving works, and canceling gets a 400. A `canceled` dream can be archived too, and canceling it again is an idempotent no-op. Checking `status` first shows whether cancel or archive is the call to make.